"Store results like telemetry, not like test logs" is the rule Anthropic's data team follows for its analytics agent's evals, as described in its June 3, 2026 article. Every run lands in a warehouse table recording the skill version, git SHA, model ID, per-assertion pass/fail, token count and wall-clock time. With that table, "Did that change help?" becomes a query. The accumulated time series also catches slow regressions that a single CI run won't.